**Q: I opened anthropics/claude-for-legal on GitHub expecting an app. What kind of repository is it, and what would I actually be editing?**

It is a Claude Code plugin marketplace, a repository that lists plugins people can install. The repository's CLAUDE.md, which guides contributors, counts twelve first-party legal plugins (commercial-legal and privacy-legal are two of them), one vendor plugin (CoCounsel), and five managed-agent cookbooks. According to that guide, most of the work falls into three kinds of editing: prompt content, meaning skills, agents and hooks; plugin metadata; and cookbook config. Application code is not where most changes happen, so a typical contribution to claude-for-legal edits a skill's text or a plugin manifest.